At link time, an app in the Claude Platform OAuth beta should save two values per customer, because later management work relies on them. One identifies the customer's profile, which lives in the app owner's organization: the user profile ID, starting with `uprof_`. The other identifies the record that linking creates between the customer's Claude organization and the profile: the `connection_id`, starting with `ocon_`.